Personalized emails to founders are drafted as one part of a three-part workflow in the Private Equity plugin for Claude. The other two parts are discovering target companies and checking the customer relationship management (CRM) system to see whether relationships already exist. Meant for sourcing new private equity deals, this workflow is the skill named `deal-sourcing`.